Claude in Microsoft Foundry, in its hosted on Azure form, runs inside the customer's Azure environment. According to Anthropic, it uses the authentication, billing and governance controls that the customer's teams already have in place. Anthropic describes the offering as Azure-native, meaning that it works with the customer's existing Azure identity, networking and governance controls.